A small agency has a fixed budget for contractors who use Claude Code. Its owner, Luis, would rather stop work for ten minutes than let requests run unchecked while the database that tracks spending is down.

The Claude apps gateway lets him choose that. Its spend check queries Postgres with a two-second timeout, and by default it fails open, letting requests through when the store can't be reached. To fail closed instead, Luis sets `enforcement.fail_closed_on_error: true`.

With that setting, an unreachable or timed-out store makes the gateway return a `429 billing_error` with this message:

```text
spend limit unavailable
```

The response names no period, gives no reset time, and has no `retry-after` header. The wording also tells his contractors that the check itself failed, since a developer who has really passed a cap sees `spend limit reached`.